# Questions and Answers: What Claude Code Shows on Screen (2.1.20 to 2.1.31)

These answers cover display and feedback changes in Claude Code, Anthropic's terminal coding tool.

**What is the colored dot in the prompt footer?**
It is the pull request (PR) review status indicator added in 2.1.20. The dot comes with a clickable link and shows whether the current branch's PR is approved, has changes requested, is pending or is a draft. Purple, introduced in 2.1.23, marks a merged PR.

**Why does a Bash command show two times?**
Version 2.1.23 changed Bash commands to display the timeout duration alongside the elapsed time.

**Can the spinner and motion be adjusted?**
The `spinnerVerbs` setting from 2.1.23 customizes the spinner's verbs, and 2.1.30 added a reduced motion mode to the config.

**Why did prices disappear from the model selector?**
For users of third-party providers (Bedrock, Vertex, Foundry), the Anthropic API pricing shown there was misleading, and 2.1.31 removed it.

**Does `/model` wait in the queue?**
Version 2.1.30 changed `/model` to execute immediately instead of being queued.

**What do size errors report?**
As of the 2.1.31 improvement, PDF and request size error messages show the actual limits, 100 pages and 20MB.

**What is the message on exit?**
It is the session resume hint from 2.1.31, which shows how to continue the conversation later.

**Where can I see what a task consumed, or get help with a problem?**
Task tool results gained token count, tool uses and duration metrics in 2.1.30. That release also added `/debug`, which lets Claude help troubleshoot the current session.